Reading what was said in a claude.ai chat, fetching a file or a project attachment, and removing a chat, file, or project when asked are all possible through code. They apply to Claude Enterprise data only, and the credential must be a Compliance Access Key with the matching scope. These read and delete operations are provided by the content endpoints of the Claude Compliance API, under `/v1/compliance/*`.